**Q: We built a spend report for a client on Claude Console. Our next client is on Claude Enterprise, so I'm budgeting time for a second implementation. How different are the routes?**

The routes are identical. The Usage and Cost Analytics API (beta) gives both organization types the same endpoints, parameters and response fields, so a single integration works for each client:

```text
GET /v1/organizations/analytics/usage
GET /v1/organizations/analytics/cost
```

Call the first for token counts and request counts, and the second for cost, which is expressed in USD. What does change is the credential: Console organizations send an Admin API credential, while Enterprise organizations send a key with the `read:analytics` scope. A few dimensions also apply to only one organization type; `api_key_id`, for instance, exists only for Console organizations.